The `zoom-meeting-sdk-web` skill, part of the partner-built Zoom plugin in anthropics/knowledge-work-plugins, sets `user-invocable: false` in its frontmatter and declares ten trigger phrases. They cover embedding meetings on the web, four front-end frameworks, the SDK's two views and SharedArrayBuffer:

```yaml
user-invocable: false
triggers:
  - "embed meeting web"
  - "meeting in react"
  - "meeting in nextjs"
  - "meeting in vue"
  - "meeting in angular"
  - "component view"
  - "client view"
  - "web meeting sdk"
  - "javascript meeting"
  - "sharedarraybuffer"
```